**Q: How do I switch thinking off on Claude Sonnet 5.5? `disabled` errors out.**

Claude Sonnet 5.5 has its own off switch. Sending `thinking: {type: "disabled"}` gets a 400 from the Claude API whose message begins `To turn thinking off on this model, send "thinking": {"type": "between_tools"}`. Send this instead:

```json
{ "thinking": { "type": "between_tools" } }
```

Three conditions apply. Effort, the depth setting in `output_config.effort`, must be `high` or below. The `thinking` object must hold no other field. The request can't include a per-message effort change. When those limits don't suit your application, the other route is to leave thinking on and choose a lower effort.